**Some of our Claude Enterprise tag keys seem to accept whatever code I like, and others are restricted. How can my script tell them apart?**

Check `allow_any_value` on each tag key, the reporting category behind a project tag (beta). The field comes back when you list tag keys through the Admin API.

When it's `false`, a project can take only a value from the list that the tag key keeps. In claude.ai this setting reads **Predefined values only**, and your script should add a missing value to the list before tagging.

When it's `true`, shown as **Any value** in claude.ai, a project can take any valid value. Archived values are the exception and aren't allowed.